Court filings get the firmest supervision rule among the three kinds of case status summary in Anthropic's legal-clinic plugin for law school clinics. Provided the clinic has enabled its formal queue, one of the supervision styles a clinic can use, every court-ready status report is flagged. The rule reads "always flagged if formal queue enabled (court filings)" and appears in the supervision routing of the `status` skill in the claude-for-legal GitHub repository.